The manager of a hospital pathology lab has a brother who writes software and praises his AI coding tool. She doubts that something good at programming could have any bearing on lab or clinic work. Anthropic takes the opposite position on its page for the webinar "Claude Code for Healthcare: How Physicians Build with AI." There the company states: "The capabilities that make Claude Code effective for software development also map well to clinical and scientific workflows." This is Anthropic's own claim, and it names two kinds of work, clinical and scientific. The manager can weigh it by watching the on-demand webinar, which offers live demos of physician-built solutions and shows the clinical and administrative problems that those practitioners are solving with Claude Code.